**Our platform team offers a GKE cluster on 1.35.2-gke.1269000 or one on 1.36.3-gke.1767000. Does it matter which I pick for self-hosted Claude Managed Agents?**

Pick the second. Sandboxes on GKE rely on the Agent Sandbox add-on, and 1.35.2-gke.1269000 is the lowest version on which it works. On any version from there up to, but not including, 1.36.3-gke.1767000, the install uses the add-on's `v1alpha1` API, and an automatic GKE upgrade can break your sandboxes. For a new install of the latest release, getting the cluster to 1.36.3-gke.1767000 or later is the first setup step whenever that's possible. Release 0.16.0 is the exception, because it should stay on GKE 1.35 with automatic upgrades held.